# Design Note: Laying Out a Custom Claude Skill for Progressive Disclosure

**Context.** We plan to package our brand guidelines as a custom Skill. Custom Skills are the user-defined kind of Claude Skill, written for specific workflows such as brand guidelines or financial models, and they are how an organization hands Claude its workflows and best practices.

**Structure.** The Skill will be a directory with SKILL.md at its center and supporting files alongside it. Its metadata goes in the YAML frontmatter of SKILL.md, within two limits: 64 characters for the name and 1024 characters for the description.

**How Claude will read it.** Skills load through progressive disclosure, so each part of our content belongs to one of three tiers.

| Tier | Content | When Claude loads it |
|---|---|---|
| 1 | Name and description | Initially |
| 2 | Full instructions, under 5k tokens | When the Skill is relevant |
| 3 | Linked files | Only if needed |

**Decisions.** Because the frontmatter is all that Claude sees at first, the description will state plainly what the Skill is for. The core guidelines will fit within the instruction tier. Longer reference material will move into linked files.

**Cost.** This loading model keeps token usage low. Until the Skill becomes relevant, only its metadata is in front of Claude; the full contents, helper scripts and resources included, arrive afterward. We pay for what a request uses.